Four of the 23 tools on Meko's Claude marketplace listing belong to none of its three larger families, which are memory, conversation and datapack. That remaining set consists of the pair `artifact_get` and `artifact_put`, plus `knowledgebase_search` and `track_token_usage`. All four come with the Meko plugin, which provides shared context for teams of AI agents and humans.